Consider a code-review agent on the Claude API that reasons at length, calls a tool to read a file, and receives the contents. The request that returns the file is billed for input that includes the earlier reasoning, even if Claude does no new thinking for that request. What is being charged is the thinking from earlier requests of the turn, which stays in the context on every Claude model while the tool loop continues.